**Why thinking can survive an API-written summary**

Replacing older messages with a summary alters the history that later thinking blocks grew out of. On the Claude API, a model with preserved thinking, for example claude-sonnet-5-5, compares earlier thinking with the conversation it came from, so such a swap matters. If the summary came from the API through the compaction beta (`compact-2026-09-04`), the comparison tolerates the swap, and thinking in the turns after the compaction block can stay usable. This comparison is called the prefix check.